A nightly job that inventories plugins for a Claude Enterprise organization does not lose its credential when the key's creator leaves the company. The organization owns the key, so it remains valid. This credential, the Enterprise Admin API key required by the Plugins API, comes with two warnings: do not share it, and do not commit it to a source repository. Anthropic's examples take it from an environment variable named `ANTHROPIC_API_KEY`.